**Q: I cover about thirty stocks and keep getting surprised by events I should have seen coming. Does Anthropic's financial-services repo have anything for that?**

Yes, the catalyst-calendar skill is meant for this problem. It belongs to the equity-research vertical plugin in Anthropic's GitHub repository anthropics/financial-services. The skill builds and maintains a calendar of upcoming catalysts across a coverage universe, which is the set of companies an analyst follows. Those catalysts include earnings dates, conferences, product launches, regulatory decisions and macro events. Its stated purpose is to help prioritize attention and position ahead of events. The repository's README cautions that nothing in it constitutes investment advice, and that its agents draft work product for review by a qualified professional.